**I noticed Claude can type straight into the terminal in the Code tab of Claude Desktop. Is that covered by the sandbox on Claude for Government, and can we disable it?**

That terminal is the user's own shell (PowerShell on Windows), and what Claude's terminal tools type there runs as the user, outside any sandbox. By default the app asks the user to approve each such command. To remove the tools, an administrator can turn them off with the **Terminal panel tools** card on the Config page. On macOS and Linux, Claude Desktop 4.23118.0 or later offers the tools in local sessions only when access is restricted by neither **Allowed network hosts** nor **Allowed workspace folders**.